A university's learning-technology coordinator wants a list of only the skills that staff have shared with the whole institution, and she has been deleting other rows from an export by hand.

On a Claude Enterprise plan, the Claude API's Get Skill Usage endpoint can filter for her. Each row's `share_status` is `private`, `organization` or `public`, and `filter[]=share_status:{value}` narrows the results. The API key needs the `read:analytics` scope.

```bash
curl -g "https://api.anthropic.com/v1/organizations/analytics/skills?date=2026-09-14&filter[]=share_status:organization" \
    -H 'anthropic-version: 2026-10-21' \
    -H "Authorization: Bearer $ANTHROPIC_API_KEY"
```

The field applies to claude.ai only. It is null for skills used only in Claude Code or Office, which have no per-skill share-status concept, and it is null when share-status reporting is not yet available for the organization.